**Q: I figured a forgotten beta header would give me a clear "header required" message. What happens in the Claude Tag API when cURL omits it?**

You get `404` on every request, as if the endpoint didn't exist, which is easy to mistake for a wrong URL. The Claude Tag API is a beta for Claude Enterprise organizations only, and a cURL request has to set its own headers. These three go on every request:

```
x-api-key: <your key>
anthropic-version: 2026-10-21
anthropic-beta: experimental-claude-tag-2026-10-21
```

A request that has a JSON body needs one more:

```
content-type: application/json
```

The key is an Enterprise Admin API key. When all of your calls return `404` at once, check the `anthropic-beta` header first.